On a self-hosted Claude Managed Agents server, the `agent_identity.*` settings control agent identity, the feature through which the server issues signed agent tokens. The server treats any one of these settings as a request to turn the feature on. From then on it needs `agent_identity.issuer` (environment variable `CMA_AGENT_IDENTITY__ISSUER`), which has no default and holds the `https://` URL that each token carries in its `iss` claim. It also needs a single place for the signing key, chosen from `key_file`, `key_secret`, and `kms_key`.